**Which key and scope do I need to read a connector request?**

Two kinds of credentials work on the Get Connector Request endpoint (`GET /v1/organizations/connector_requests/{directory_connector_id}`), part of the beta Connectors API for Claude Enterprise organizations:

- An Admin API key carrying either the `read:connectors` scope or the `read:org_audit` scope.
- A Compliance Access Key carrying the `read:compliance_org_data` scope.

The second option has a condition attached: `read:compliance_org_data` is accepted only while the Compliance API is enabled. If the Compliance API is off, that scope won't get you in, so use an Admin API key with one of the two scopes above instead.